# Beta features on Claude Platform, winter 2026–27: what each one offers and to whom

Several Claude Platform capabilities carried the beta label around the turn of the year. They serve different audiences, and their conditions differ.

For developers whose responses get cut short, there is Resumable Messages, introduced on December 22, 2026 behind the beta header `resumption-2026-10-08`. It addresses three kinds of stop: reaching `max_tokens`, hitting the server timeout, and `pause_turn`. A response that ends in one of these ways can come with a resumption token. Claude carries on from where it left off once the client resubmits the complete blocks along with the token.

For Claude Enterprise administrators, the Claude Tag API added two groups of endpoints the same day, both requiring the header `experimental-claude-tag-2026-10-21`. One group manages the service credentials of a Claude Tag Bundle. The other manages the bundle's allowed or blocked domains. Access comes through Enterprise Admin API keys, and an existing key with the `write:claude_tag` scope is able to make either kind of change.

For teams that read member settings, the Compliance API's user preferences endpoint is also in beta, and its output changed on January 5, 2027. It began withholding saved instructions for certain members: some of those who were part of a domain claim, and some who had started moving personal account data into an organization. An empty result for such a member therefore doesn't show that nothing was saved, and the result stays empty even after the member saves new instructions.